Predictable costs were one of Anthropic's stated aims in helping companies roll out Claude Cowork across many teams. An admin can open the admin console, give each team its own budget, and revise those budgets after learning how much a given team requires. Anthropic named this feature group spend limits when it announced it on April 9, 2026.